Priya maintains a mapping library and wants newcomers' pull requests held to a stricter standard than her regular collaborators' work, without checking each author by hand.

Claude Code Action, a GitHub action that runs Claude Code on pull requests and issues, has a recipe for this. Its solutions guide (`docs/solutions.md` in `anthropics/claude-code-action`) offers "Review PRs from External Contributors", meant for applying stricter review criteria to external or new contributors. The workflow fires on the `pull_request` types `opened` and `synchronize` (new commits), and an `if:` condition lets the job run only for first-time contributors:

```yaml
name: External Contributor Review
on:
  pull_request:
    types: [opened, synchronize]

jobs:
  external-review:
    if: github.event.pull_request.author_association == 'FIRST_TIME_CONTRIBUTOR'
```

Priya needs to know one limit: as written, this workflow doesn't run Claude on pull requests from forks, which is where first-time contributors' pull requests come from.